`PR Steward hasn't started: your organization has no extra usage available` is a comment from Claude Code's PR Steward on a GitHub pull request. An Owner of the Claude organization has to add usage credits or raise the spend limit in **Organization settings > Usage** (claude.ai/admin-settings/usage). What happens next depends on the case. If you had asked PR Steward to start, it starts once you ask again. If you hadn't, it starts at the next push. On a pull request that a bot opened, comment `@claude steward` instead.